**Is the `fast-mode-2026-02-01` beta header still mandatory for fast mode on Claude Fable 5.2? Our client attaches it to every call.**

No, fast mode on Claude Fable 5.2 doesn't need that header. On the Claude API, a Messages API request to `claude-fable-5-2` asks for fast mode with `speed: "fast"`, and the `fast-mode-2026-02-01` beta header can be left out. Removing it isn't urgent on the Claude API either, because requests there that still send the header keep working. You can migrate your Claude API traffic with the client as it is and delete the header in a later cleanup.